**Q: If I sign in through Claude's command-line tool, whose identity do my requests use, and can they touch every workspace in our org?**

They use your identity, and they reach a single workspace. CLI sign-in with the `ant` CLI is the Claude API authentication method meant for your own computer, as you work. It is scoped to one workspace in your Claude Console organization and acts as you personally.

```bash
ant auth login
```

After this command, your code gets a short-lived access token for the workspace you selected. For code that runs in CI or on a server or cluster with an identity provider, and acts as a non-person identity, the matching method is Workload Identity Federation, which acts as a service account.